# The four control calls of a local recording

`IMeetingRecordingController` is the Zoom Meeting SDK interface that provides local recording, the saving of meeting video and audio to disk as MP4. The Windows example in the partner-built Zoom plugin (`anthropics/knowledge-work-plugins`) wraps four of its calls in small functions. Each wrapper returns at once if the global pointer `g_recordController` is null, and each compares the returned `SDKError` with `SDKERR_SUCCESS`.

Starting is the only wrapper guarded by a permission check:

```cpp
void attemptToStartRecording() {
    if (!g_recordController) return;

    if (!canStartRecording()) {
        return;  // Permission request will trigger callback when granted
    }

    time_t startTime;
    SDKError err = g_recordController->StartRecording(startTime);

    if (err == SDKERR_SUCCESS) {
        std::cout << "Recording started at: " << startTime << std::endl;
    } else {
        std::cerr << "Failed to start recording: " << err << std::endl;
    }
}
```

`StartRecording` takes a `time_t` by reference and supplies the start time through it. A failed check ends the function, and where a permission request went out, the grant callback produces a fresh attempt. The same function serves the role-change handlers: `onIsHost()` and `onIsCoHost()` both call it, so permission is tested anew after a promotion.

Pausing and resuming are single calls without arguments:

```cpp
SDKError err = g_recordController->PauseRecording();
```

```cpp
SDKError err = g_recordController->ResumeRecording();
```

Stopping also takes no argument, but success does not yet hand over a file. After `g_recordController->StopRecording()` returns `SDKERR_SUCCESS`, the app waits for the listener callback `onRecording2MP4Done`, whose `szPath` parameter carries the final file path.